**I keep seeing "live artifacts" mentioned for Claude Cowork. What are they, and why can't I change mine anymore?**

A live artifact is any artifact that was made in Claude Cowork before August 19, 2026. The date of creation is what puts an artifact in this category. Yours haven't gone anywhere: they remain in your Artifacts view, they keep working, and you can still open them and share them. The one thing you lose is in-place editing. If you need to change one, you have to republish it as a new artifact first, and the republished version can be edited normally.